According to the `ncr-writeup` skill in Anthropic's Claude for Manufacturing plugin, a recurrence after a closed CAPA (corrective and preventive action) is a materially more serious finding than a first occurrence. It says that the fix did not work, was never really implemented, or addressed a symptom. The skill adds that such a finding changes what happens next and who needs to know, and that in an audit it is the difference between a minor observation and a systemic finding.